**Q: I just became an admin for our Claude Team organization, and my manager wants "the join link" posted in Slack. I've clicked around and can't find it. Help?**

That's the invite link, and on Claude Team and Enterprise plans it sits behind the "Add member" button:

1. Go to Organization settings > Members and click "Add member."
2. Select the "By invite link" tab.
3. Turn on the Invite link toggle if it's off.
4. Click the button to the right of the link to copy it.

Paste it into your Slack channel. An email thread or a team wiki works too. The link expires 90 days after creation, and organizations that use SSO (single sign-on) don't have invite links.